HCLTech was bringing Claude into its business in three places under the partnership Anthropic announced on October 21, 2026. The first was a dedicated Anthropic Business Unit and Center of Excellence, through which it would build agentic solutions on Claude for clients. The second was HCLSoftware products. The third was AI Force, the platform it uses to run IT services for clients. HCLTech was designing each of the three with guardrails and human review.